**Q: `period` on the spend limit approve call: required? Which values?**

It is optional. The Claude API's beta Approve Spend Limit Increase Request endpoint (`POST /v1/organizations/spend_limit_increase_requests/{spend_limit_increase_request_id}/approve`) accepts `"daily"`, `"weekly"` or `"monthly"` for the `period` body parameter. The period is the window over which the spend limit resets, and `amount` caps spend within each window.

When you omit `period`, it defaults to the period the member was blocked on. A member stopped by a weekly limit therefore gets a weekly per-user limit from this body:

```json
{"amount": "50000"}
```

To choose the window yourself, name it explicitly, as in `{"amount": "50000", "period": "monthly"}`. The default is not fixed at monthly.